The Python functions `moderate_message` and `assess_risk_level`, from Anthropic's content moderation guide for the Claude API, accept identical inputs: the message to check and the list of unsafe categories. What separates them is the verdict they request from Claude. The first asks for a Boolean `"violation"` field, which makes the decision binary. The second asks for a numeric `"risk_level"` field, which makes the decision graded.

```python
violation, violated_categories, explanation = moderate_message(
    comment, unsafe_categories
)
risk_level, violated_categories, explanation = assess_risk_level(
    comment, unsafe_categories
)
```